**A colleague told me Gumloop agents look back at their own work and get better. Is that right, and can I judge the quality myself?**

Your colleague's account matches what Gumloop claims for its AI agent platform. Its Claude Marketplace listing includes a feature called "Self improvement," described this way: "Agents review their runs and improve how they work." You also have a part in judging quality, because the listing says you can score runs against the standards you set. The feature therefore has two pieces. The agents review their own runs, and the yardstick used for scoring those runs is one that you define.